**Terminal walkthrough: from `download.tar` to a created EFS bucket**

An approved platform has just received `download.tar` from its Anthropic account team. The company serves Claude to end customers on Claude models on Google Cloud (Google managed) and is setting up Enterprise Frontier Safeguards (EFS), which is in beta. The archive is the Terraform module for the Cloud Storage buckets where retained prompts and responses will be stored. The whole setup calls for Terraform 1.9 or later, `jq`, the `ant` CLI, and the gcloud CLI signed in through `gcloud auth login`.

First comes unpacking, followed by the file checks that `module/cms-setup/README.md` describes:

```bash
mkdir module && tar -xf download.tar -C module
```

Next, the project that will hold the bucket gets its services turned on:

```bash
gcloud services enable \
  storage.googleapis.com cloudkms.googleapis.com iam.googleapis.com \
  --project=BUCKET_PROJECT_ID
```

This platform calls only US multi-region endpoints, so one bucket is enough. The file `main.tf` sits beside the `module` folder:

```hcl
module "anthropic_cms" {
  source           = "./module/cms-setup"
  project_id       = "BUCKET_PROJECT_ID"
  anthropic_org_id = "YOUR_ANTHROPIC_ORGANIZATION_ID"
  contents         = "records_transcripts_cases"

  buckets = {
    us = {
      name           = "YOUR_BUCKET_US"
      location       = "us-west3"
      endpoint_group = "us"
    }
  }
}

output "anthropic_enrollment" { value = module.anthropic_cms.enrollment }
```

The value for `anthropic_org_id` comes from the organization settings page in the Claude Console. Each additional region would get its own entry in `buckets`. The bucket name has to be globally unique, and it is permanent, as is the location.

Four commands create the bucket:

```bash
gcloud auth application-default login
terraform init
terraform plan -out=efs.plan
terraform apply efs.plan
```

The first of them is a second gcloud sign-in command, run in addition to the earlier `gcloud auth login`. The plan is saved as `efs.plan`, and that saved file is what gets applied.